**The Claude Code panel in VS Code looks the same after turning on the new design**

Suppose the chat panel and sessions list of the Claude Code VS Code extension keep their earlier appearance even though you checked the design setting's box and reloaded the window. The fix has three parts: bring VS Code up to date, bring the Claude Code extension up to date, and run **Developer: Reload Window** once more. This troubleshooting step applies to the **New Look** setting, `claudeCode.newLook`.